**Context-Switching Contract: when to clear state**

The Context-Switching Contract in the partner-built Zoom plugin (Anthropic's knowledge-work-plugins repository) includes a rule about removing engagement state in Zoom Contact Center integrations. Its wording is: "Clear or archive engagement state only when end-state logic is complete." The condition covers both actions, so neither clearing nor archiving should happen while the logic that handles an engagement's end is unfinished.